`actor.email` was dropped from two reports in the Claude Enterprise Analytics API with Claude API version `2026-10-21`: the per-user usage report and the per-user cost report. Its replacement in both is `actor.email_address`. A request sent with `anthropic-version: 2026-10-21` gets reports that lack the old field, so parsing code for either report has to switch to the longer name.